Sharing processes, rather than comparing outputs, is the reason a teacher sits down with a colleague after completing a real task with AI. The teacher brings along the log of notes recorded while working. This colleague debrief follows the exercise "End-to-end 4D workflow," named for Delegation, Description, Discernment, and Diligence, in the Claude Academy course AI Fluency for K-12 Educators.